**Q: When Claude starts a valuation with the dcf-model skill from Anthropic's financial-services repo, where does it get its numbers?**

The dcf-model skill has Claude gather two kinds of data before building the discounted cash flow (DCF) model.

For market data, Claude is told to check the available MCP servers (the data connectors configured for it), use web search/fetch for stock prices, beta and other market metrics, and ask the user if specific data is needed.

For historical financials, Claude is told to check MCP servers such as Daloopa, ask the user if the data isn't available via MCP, and extract figures manually from 10-Ks if necessary. That manual extraction from SEC EDGAR filings is the fallback. Model construction begins after both kinds of data are gathered.